Agent Skills exist as directories on a virtual machine. On Claude Platform they run in a code execution environment, which supplies Claude with three things: filesystem access, bash commands and the ability to execute code. Claude interacts with a Skill's directory through the same bash commands that a person would type to navigate files on a computer, for example `cat` to display the Skill's main instruction file, `SKILL.md`.